**Letting unwatched sessions act without approval**

Background sessions in Claude Code can act without asking for approval while nobody is watching them, and for that reason the mode requires a recorded acceptance of the bypass disclaimer. If you have never accepted it, the disclaimer appears as you open agent view (a research preview) with this mode, and agreeing puts the sessions launched from that view into it. The mode is `bypassPermissions`, and two equivalent commands request it:

```bash
claude agents --permission-mode bypassPermissions
claude agents --dangerously-skip-permissions
```